After each experiment with his recipe search assistant, Omar copies scores from the console into a notes app. A week later he no longer knows which numbers came from which version.

The Claude Cookbook's retrieval augmented generation guide (July 2024) writes its aggregate metrics to a labelled JSON file. For Level 3, which combines summary indexing with re-ranking by Claude, the Python code is:

```python
with open("evaluation/json_results/evaluation_results_level_three.json", "w") as f:
    json.dump(
        {
            "name": "Summary Indexing + Re-Ranking",
            "average_precision": avg_precision,
            "average_recall": avg_recall,
            "average_f1": f1,
            "average_mrr": avg_mrr,
            "end_to_end_accuracy": e2e_accuracy,
        },
        f,
        indent=2,
    )
```

The `name` key identifies the pipeline as "Summary Indexing + Re-Ranking". Four keys hold retrieval averages (precision, recall, F1 and mean reciprocal rank), and `end_to_end_accuracy` holds the score for final answers. Omar can save one such file for each version of his assistant, with its own name and path.